The morning after upgrading the Anthropic Python SDK from `0.x` to v1, Darnell, a site reliability engineer, notices that calls to Claude have vanished from his traces. No error appeared, and the application works. A colleague reports that the fake HTTP responses in their test suite have stopped applying to SDK calls too.

Both symptoms have one cause. Version 1 sends requests through `httpx2`, a fork of `httpx`, while their tools hook `httpx` itself. The mocking libraries `respx`, `pytest-httpx` and `vcrpy`, along with OpenTelemetry and Sentry `httpx` instrumentation, keep working but silently stop seeing the SDK's requests.

The fix is to call `httpx2.alias_httpx()`:

```python
import httpx2

httpx2.alias_httpx()
```

Order matters, because the call must run before anything imports `httpx`. Darnell puts it ahead of the instrumentation import in the application, and his colleague puts it ahead of the mocking library import in the tests.